**Opus models default to `high` effort, right? I swapped in Claude Opus 5.5 and never set the parameter.**

That holds for Claude Opus 5 and earlier Opus models, but Claude Opus 5.5 defaults to `medium`. Since your requests leave out `effort`, the parameter that controls how many tokens Claude spends, they now run one level below where they ran before.

`medium` is also the recommended place to begin. All five levels are available on Claude Opus 5.5 (`low`, `medium`, `high`, `xhigh`, `max`), so try several against your own tasks instead of reusing an older model's setting. In the Messages API you choose one with `output_config.effort`. If you settle on `xhigh` or `max`, set `max_tokens` to a large value.